When a plugin's script has checked something and needs to allow it, stop it or get confirmation, it has three possible answers: `approve`, `block` or `ask_user`. The script writes its choice to stdout as the `decision` value of a JSON object and adds a `reason`, for example `{"decision": "block", "reason": "File write violates naming convention"}`. The create-cowork-plugin skill in Anthropic's knowledge-work-plugins repository gives this as the output format for command hooks in Cowork plugins.